An older release that you redeploy may be missing keys that a rotation introduced, and self-hosted Claude Managed Agents reports this as `sealed under a different encryption key`. Open the old `.env` if you use Docker Compose, or the `cma-server-keys` Secret if you use Kubernetes. Enter the newest key as `CMA_STORE__CREDENTIALS_ENCRYPTION_KEY`. Next, see whether the new release has a retiring-keys value, and if so, copy it into `CMA_STORE__CREDENTIALS_ENCRYPTION_KEYS_RETIRING`. Restart the old server once the variables are in place.